Capping how long a stream may take to start on Bedrock, Vertex, Foundry or another cloud upstream of the Claude apps gateway became possible in Claude Code 2.1.295: past the limit you set, the result is a failover or a 502. The setting is `timeouts.upstream_ttfb_ms`. A second need, keeping unlisted models away from a given upstream even during failover, was met in the same version by an optional list available on every upstream. Its entries accept one `*` as a wildcard, and its name is `models`.